A junior developer at a travel agency wants to learn how an AI model could open a website, read what is there and fill in a form, and she would rather study working code than start from an empty file. The Browser Automation Demo with Claude fits that goal. It lives in the `browser-use-demo` directory of Anthropic's claude-quickstarts repository on GitHub and is a reference implementation for building browser automation with Claude using Playwright, which carries out the browser actions. The demo supplies a Streamlit interface running in a container, and it shows how to give Claude the ability to navigate websites, interact with DOM elements (the parts that make up a page's structure), extract content and fill forms. She should treat it as study material: its README says the demo is for learning and development purposes only and is not for production use.